**First time doing this. What do I click to hook our private github.com plugin repo up to our claude.ai organization?**

You're adding a plugin marketplace, meaning a repository that lists your plugins. For a private or internal repository on github.com:

1. Open **Plugins & skills** or **Plugins** in **Organization settings**.
2. On **Plugins & skills**, select **Add**, then **Sync from GitHub**. On **Plugins**, the first button is **Add plugins** instead.
3. If **Connect to GitHub** appears, select it and authorize; GitHub sends you back to the dialog.
4. Pick the repository, installing the Claude GitHub App if it isn't listed.
5. Check that **Sync automatically** is on.
6. Set the **Default access** for the marketplace's plugins.
7. Select **Create**.